**Q: We already run threat intel, brand protection and endpoint products. What gap is Outtake supposed to fill?**

The gap, according to Anthropic's July 2026 article on Outtake, is that legacy security tooling guards only one slice of the attack chain at a time. That chain has three stages: attackers weaponize public data, build impersonations as lures, and then exploit internal systems. Threat intelligence tools monitor the public-data stage. Brand protection tools watch for impersonations. Endpoint tools guard the internal systems.

Outtake, an AI cybersecurity platform, instead unifies the full digital trust attack chain into a single defense. It does this with fleets of AI agents that autonomously detect, investigate, and dismantle threats aimed at its customers.